**Why Opus 5.6 or Sonnet 5.6 requests return 400 through the Claude apps gateway**

A 400 error stating that Opus 5.6 or Sonnet 5.6 `is not in the operator's model allowlist` continues until the administrator lists the model. Turning on `auto_include_builtin_models` doesn't cover these two. The gateway server needs Claude Code v2.1.354 or later, and the model's built-in ID goes in the `models` block of `gateway.yaml` before any older Opus or Sonnet entry:

```yaml
models:
  - id: claude-opus-5-6
    upstream_model:
      bedrock: us.anthropic.claude-opus-5-6
```

The `bedrock` value is the Amazon Bedrock ID. Where an upstream provider's own list or a policy's `availableModels` leaves the model out, it must be added there too.